An explicit yes to the question "Have you reviewed this classification call with an attorney?" is required before a non-lawyer can get a final "IC viable" or "use this classification" answer about a proposed worker engagement. Until then, the user can receive only a marked-DRAFT analysis meant for attorney review. These are the instructions Claude gets, when the user's Role is Non-lawyer, from the `worker-classification` skill in the employment-legal plugin of Anthropic's claude-for-legal GitHub repository. IC there means independent contractor.